Hana builds mobile games. She has already confirmed that no `CLAUDE.md` sits on her project path and that her Claude Code version is recent enough, but Claude still knows nothing about the conventions in her repository's `AGENTS.md` instruction file.

One setting remains to check. In a terminal session of Claude Code, she types `/config` to open the settings panel and looks for **Project instructions**. She needs to confirm that it isn't set to `claude-md` or `managed-only`. Hers reads `claude-md`, so that is the value to change.

Had **Project instructions** been missing from the panel altogether, that would have told her something different: her session is one that can't load `AGENTS.md`. In that case the way forward is a `CLAUDE.md` placed next to `AGENTS.md` that imports it.